**Q: Claude Fable 5.2 has higher input prices than Claude Opus 5, so cache hits must cost more too, right?**

No, they cost less. A prompt cache read, meaning tokens served from the prompt cache, is billed at $0.20 USD per million tokens on Claude Fable 5.2 and $0.50 USD per million on Claude Opus 5. Reading 10 million cached tokens therefore costs $2 on Claude Fable 5.2 and $5 on Claude Opus 5, even though regular input runs the other way ($8 versus $5 per million tokens).

The cache read price is set per model, so don't carry either figure over to other models. The size threshold doesn't move in this migration: the prompt caching minimum is 512 tokens on both models.